**Beta message method to standard method: what's the mapping per SDK?**

*Reviewing migration PRs in languages I don't write daily. Need a before/after reference.*

Beta header cleanup in `/claude-api migrate`, the `claude-api` skill's model upgrade subcommand, removes beta headers that the target Claude model doesn't require and switches calls back from the beta method to the standard one. The general form comes first, then the language-specific spellings:

```text
client.beta.messages.create()       → client.messages.create()
Go:   client.Beta.Messages.New()        → client.Messages.New()
Java: client.beta().messages().create() → client.messages().create()
C#:   client.Beta.Messages.Create()     → client.Messages.Create()
PHP:  $client->beta->messages->create() → $client->messages->create()
```

In every pair the only difference is the beta segment. Go uses `New()` where the others use a create method, both before and after the change.